**What goes wrong if I put camera moves in a Seedance segment prompt?**

The first-frame reference in the QuickDesign skill (anthropics/claude-plugins-community) calls camera-motion direction inside a 4-15 second Seedance R2V (reference-to-video) segment unreliable, and it names three failure modes. First, the instruction can be ignored, with Seedance choosing its own motion regardless. Second, it can be randomized, so that three segments come back with three visibly different motion personalities. Third, it adds prompt noise that competes with the scene description and the quoted speech. QuickDesign, whose CLI generates video with Seedance 2.0, also notes that such direction may be applied inconsistently from one Seedance call to the next.